After putting Claude's buttons on his Android home screen, Henrik, a retired surveyor, felt that the panel didn't suit his layout. He wanted it to take up a different amount of room next to his other icons, and he was about to remove it and start over.

Starting over isn't needed, because the Claude Android widget can be resized after it has been placed. Henrik drags the edges of the widget until it is the size he wants. Resizing is the last step of adding the widget, coming after he has dragged it from the "Widgets" list to a spot on the home screen and released it. The step is optional, so anyone content with the size as placed can skip it. The Claude widget, with its chat, camera and microphone buttons, is available on Android 8.0 Oreo and above.